Position decides what a change to a request costs. A tool result added at the end of the conversation has nothing behind it, which makes it the ideal case, while an edit nearer the front means all later tokens get processed again. The fixed order is tool definitions first, the system prompt second, and the conversation last, led by `CLAUDE.md`, and matching runs from the first token forward. These rules, set out by Lydia Hallie on August 14, 2026, govern the prompt cache that Claude Code handles automatically but that users can break, causing cost spikes.